Halfway through scoping a support-ticket agent, Darnell realises his co-founder holds the login token for their helpdesk and is on a flight until tomorrow. He wants something running today anyway.

Anthropic's launch-your-agent skill, which builds agents on Claude Managed Agents, has a rule for this called the "credential test". If a key or token isn't available right now, v0, the first version of the agent, does without it. One route is to substitute public web content or pasted samples, so Darnell could paste in a handful of tickets. The other is to mock the connector, using the outbox or custom-tool pattern with the endpoint schemas in the skill's `mock-connectors.md` file.

Mocking has a specific benefit: the agent's behaviour is already shaped for the real system. Once the token is in hand, the credentialed version, which keeps it in a vault, is swapped in.